# Predict the outcome: four exercises on the Anthropic PHP SDK

**Exercise 1.** More than 20 message batches exist. Which ones does this print?

```php
$page = $client->beta->messages->batches->list(limit: 20);

foreach ($page->getItems() as $item) {
    echo $item->id, PHP_EOL;
}
```

*Answer.* Only those on the current page. List methods in the Claude API are paginated, and `getItems()` does not move past the page in hand. Replacing it with `pagingEachItem()` makes the SDK's auto-paginating iterator issue more network requests and yield items from this page and every later one, with no manual page requests.

**Exercise 2.** What does the request body contain for `messages`?

```php
$message = $client->messages->create(
    maxTokens: 1024,
    messages: [['role' => 'user', 'content' => 'Hello, Claude']],
    model: 'claude-opus-5-6',
    requestOptions: RequestOptions::with(
        extraBodyParams: ['messages' => [['role' => 'user', 'content' => 'Goodbye']]],
    ),
);
```

*Answer.* Just the "Goodbye" message. When an `extraBodyParams` key matches a documented parameter, the extra value takes the place of the entire parameter along with anything nested in it.

**Exercise 3.** A developer passes the same query parameter as a documented argument and again in `extraQueryParams`. Is that acceptable?

*Answer.* No. A query parameter should be set in exactly one of the two places.

**Exercise 4.** Middleware is code that runs around each HTTP request. One middleware throws, in three separate runs, a `\RuntimeException`, a PSR-18 `ClientExceptionInterface` and an `Anthropic\Core\Exceptions\RetryableException`. What does the caller observe?

*Answer.* The `\RuntimeException` arrives unchanged, as middleware exceptions normally do. The PSR-18 exception counts as a connection error and shows up as `APIConnectionException`. The `RetryableException` triggers another attempt, and the caller receives that same exception only when the retries are used up.